# A tour of the files in the docker-memory demo

The docker-memory demo in Anthropic's claude-quickstarts repository defines a managed agent with persistent memory in a few files. Some describe resources for the `ant` CLI, and others build the container that serves each session.

## Resource files

`ant apply` reads one file per resource, shows a plan, and creates all three resources after approval.

- `agents/memory-demo.md` is the agent. The frontmatter holds its configuration and the prose is its system prompt.
- `environments/self-hosted.yaml` is the self-hosted environment.
- `memory_stores/user-preferences.yaml` is the memory store.

The agent pins `tools: [{type: agent_toolset_20260401}]` because that is the toolset `worker.py` serves. A server-default toolset contains tools the worker does not own, and the session stalls with `tool 'repl' not owned by this runner`.

## The lockfile

`claude-lock.json` remembers which resources those files became. When the agent file is edited and `ant apply` runs again, the result is a new version of the same agent. The quickstarts repository ignores the lockfile, since each reader creates separate resources, and the demo's README advises committing it in a project of your own.

## Container files

The `Dockerfile` builds on `python:3.12-slim` and adds the `anthropic` SDK, version 1.9.0 or later, along with `rg`, `git`, `curl` and `jq`.

`worker.py` runs inside that image. It pulls the sessions token out of the per-session secret given to the container and calls `EnvironmentWorker.handle_item()` from the SDK. That call downloads and syncs memory, dispatches tools, sends the lease heartbeat, and force-stops on exit.